**Scope of the Claude Opus 5.6 prompting patterns**

The Claude Opus 5.6 prompting patterns are techniques and sample prompt text for adjusting the model's behavior, covering areas such as effort, agentic work, written and visual output, and refusals. Their audience is applications that call the Claude API directly. Claude Code is a different case: it constructs its own requests and prompts, so there is no need to add the Opus 5.6 sample text to Claude Code itself.